**Stopping a Claude Code hook from running every time**

If a formatter in Claude Code runs after each tool call when it should run only after files are edited, the hook has not been filtered. A hook is a shell command attached to a lifecycle event such as `PostToolUse`, and the unfiltered behavior is to fire whenever that event occurs. The setting that cuts this down to the relevant cases is the hook's `matcher`, which sits beside the inner `hooks` array in a settings file such as `~/.claude/settings.json`.